Before you tap to approve an email or a purchase that an agent has prepared for you, read what it is about to do. That advice applies directly to Claude Duet during its research preview, because the agent may misunderstand a thread or misjudge how urgent something is. The same care goes for drafts, such as replies it has written for your review: read them first and confirm them afterward.